A restaurant-booking agent must check table availability on the exact turn a diner proposes a time. It runs on Claude Fable 5.2, which answers forced `tool_choice` with a 400 error. The developer considered rewriting the system prompt for that turn, but on Claude Fable 5.2 changing `system` invalidates the thinking blocks sent back.

A mid-conversation system message fits better. This is a `role: "system"` message placed within the conversation, on the platforms that support it. Append it after the most recent `user` turn and have it do three things: name the tool, state that the call is required for this turn, and tell Claude to begin its response with that call.

Because the message is added at the end, nothing earlier changes. Prompt cache hits on the previous turns survive, and their thinking blocks remain valid.